**"No number" doesn't mean "newest"**

A sailing-forecast service left version numbers out of its Terraform agent references, assuming everything would follow the newest prompt. After several prompt updates, the forecasts still read as they did months ago.

In the Anthropic Terraform provider, an agent reference without `version` stays where it is. An `anthropic_beta_deployment` with no `version` remains on its version when the agent gets a new one.

An `id`-only entry in a `predefined_agents` list, which names agents for subagents or workflows, also stays. It takes the latest version at two moments only: when the entry is first applied, and when its position in the list changes, such as after adding or removing an entry above it.

To follow updates, reference the attribute:

```hcl
{ agent = { id = anthropic_beta_agent.tides.id, version = anthropic_beta_agent.tides.version } }
```